**Worked example: adjusting hooks and memory in VS Code**

Priya uses Claude Code 2.1.359, released January 5, 2027, in VS Code. She wants Claude to write a hook for her project and she wants auto-memory off there.

She starts with `/update-config`. In the desktop app and VS Code, this release cut the context that the command uses to about 14,000 tokens, down from 120,000. That is roughly 106,000 tokens fewer.

Next she describes the hook. A hook responds to a hook event, receives input fields and signals a result through its exit code. The release improved the hooks that Claude writes because `/update-config` began listing every hook event, the input fields of each, and what each exit code does. Claude has that list available while writing hers.

Before she keeps the hook, she notes a trade-off from the same release. Recovery from short network outages became faster: Claude Code retries within seconds of the network coming back, where it used to take up to 40 seconds. That improvement applies without hooks set up, so once her hook is in place she no longer meets its condition.

Her last stop is `/memory`, which holds the Auto-memory switch. Version 2.1.359 made the switch say which projects it covers, so she reads that before changing it. Her project has its own setting for auto-memory, and the release also made turning the switch off work in such a project. She turns it off.